**Q: I passed `--config ./servers.json` to the MCP Inspector expecting it to create the file. It errored instead. Bug?**

That's intended. `--config <path>` opens a read-only session against an existing config file. The MCP Inspector serves the file as-is and never writes, seeds or migrates it, so a missing file is an error. The web UI won't let you edit it either. The flag has no default location, which means you must pass it with a path whenever you want this kind of session:

```bash
mcp-inspector --config ./servers.json
```

If you wanted a file that gets created when absent and that you can edit in the web UI, use `--catalog <path>`, the Inspector's writable server list.